A systems administrator at a regional hospital supplier wants the operations team to start delegating tasks to Claude next week, while other departments wait until they have been trained. She also wants a way to switch the whole thing off if plans change.

Claude Cowork gives admins both controls. They can toggle Cowork off for their organization at any time in Admin Settings. For finer control, role-based access controls, which grant access according to a person's role, let admins manage Cowork access across teams.

She can use role-based access to open Cowork to operations and hold it back elsewhere. If the company decides to pause entirely, the toggle in Admin Settings turns it off for the whole organization.